**Q: My loop waits for `end_turn` on a Managed Agents session stream and sometimes never returns. Isn't that how a session finishes?**

It is only one of the ways a session goes idle. In Claude Managed Agents (beta header `managed-agents-2026-04-01`), the `session.status_idle` event carries a stop reason, and values other than `end_turn` can mean that the session is waiting on a tool confirmation or has run out of retries. A loop that accepts only `end_turn` keeps reading in those cases and hangs.

Exit on any `session.status_idle` event, and inspect `ev.stop_reason.type` to learn why the session stopped. In Python, inside the loop over the session-level stream:

```python
for ev in stream:
    if ev.type == "session.status_idle":
        if ev.stop_reason.type != "end_turn":
            print(f"idle without end_turn: {ev.stop_reason.type}")
        break
    elif ev.type == "session.status_terminated":
        break
```

The second branch also ends the loop after an unrecoverable session error.